A procurement manager is preparing for a call with a packaging vendor. She knows the vendor's name but not where the agreement is filed, and she has no time to read forty pages before the meeting.

Her company's legal team keeps its contracts in Chamelio, a platform for in-house legal teams that has a connector for Claude. With that connector, Claude can search contracts by name or by structured fields. Once it finds the agreement, Claude can read the contract's extracted fields, its summary and its attributes. So she can ask Claude to locate the packaging vendor's contract by name and report what those fields and the summary say. Had she not known the name, a search on structured fields would have been the other route. The search runs as her signed-in Chamelio user.